Someone chats with Claude about trends in their numbers, says the word "spreadsheet", and a Skill springs into action although only discussion was wanted. That Skill should have remained inactive. When evaluations show this kind of accuracy slipping, the remedy is a revision of the description or instructions that the Skill carries. In enterprise evaluation of Agent Skills, the dimension that catches such misfires is triggering accuracy.